**Our Claude Desktop users get interrupted when the device-code token runs out mid-task. Do refresh tokens work, and can we revoke them?**

They do, provided that `inferenceGatewayBaseUrl` shares the `bootstrapUrl` origin, so the same sign-in serves inference as well as the configuration fetch. In that case, a bootstrap server in device-code mode may return a `refresh_token`, optionally with `refresh_token_expires_in` in seconds. When the access token approaches expiry during use, Claude Desktop renews it by sending an RFC 6749 `grant_type=refresh_token` POST to your `token_endpoint` instead of interrupting the user.

One limit remains: if the access token has already expired by launch, the configuration fetch still asks the user to sign in.

To revoke the refresh token and force a fresh sign-in, answer `400` with:

```json
{"error":"invalid_grant"}
```